**From a developer writing tests:** My test asserts that when a multiagent session exhausts its spend cap, all threads flip to `budget_reached` in the same instant. It's flaky. Bad assumption?

**Answer:** Yes, that assumption doesn't match how Claude Managed Agents behaves. The session budget (beta) is shared across the threads, but each thread pauses independently as the cap is reached. The platform stops issuing new model requests and lets a request already in flight complete. For a while, then, one thread can be paused at `budget_reached` while another is still finishing its request. Write the test to tolerate that mixed state, and expect the session's `usage.list_cost` to read at or a fraction past `max_list_cost` once it pauses.